**Q: Three embedding vendors pitched us this month and all claim to be the best. What should I ask them?**

Ask about three things. The first is training data: how large the model's training dataset is, and how relevant it is to the domain you want to embed. The second is inference performance, which covers embedding lookup speed and end-to-end latency. The third is customization, meaning whether you can continue training on private data or specialize a model for a very specific domain.

How much weight each one gets depends on your needs and preferences. Inference performance is particularly important if you are planning a large-scale production deployment. Teams on Claude Platform face this choice because Anthropic offers no embedding model itself and advises assessing a variety of vendors.